`agent.custom_tool_use` is the event through which a Claude Managed Agents session asks your code to run a custom tool. Before doing anything, read the event's `evaluated_permission`. An `ask` has to be confirmed before the tool runs, and a `deny` must be neither run nor answered. For a call that may proceed, the reply is a `user.custom_tool_result` event, sent from PHP like this:

```php
// $event is the agent.custom_tool_use event
$client->beta->sessions->events->send(
    $session->id,
    events: [
        [
            'type' => 'user.custom_tool_result',
            'customToolUseID' => $event->id,
            'content' => [['type' => 'text', 'text' => 'All 42 tests passed.']],
        ],
    ],
);
```